Code Execution, a tool on Claude Platform, supports both file upload and container reuse. File upload lets an integration supply files for the tool to work with, and container reuse means a container can be used again. Besides these two capabilities, working with the Code Execution tool involves its setup and handling the responses it produces.